**Q: Laptop went to sleep, SSE connection died, and my Claude Managed Agents client came back up missing a chunk of the agent's work. Is there a setting that makes the server resend it?**

SSE (server-sent events), the transport for Managed Agents session events, has no replay, so recovery falls to your client. A freshly opened stream begins at "now", and anything emitted during the gap is missed silently.

Fill the hole from history. When you reconnect, fetch the full event history with `events.list()` before you consume the new live stream. History and the live stream can overlap as the stream catches up, so remember the event IDs you have already handled and skip repeats. In the TypeScript SDK, both `list()` and `stream()` are on `client.beta.sessions.events`.